An education nonprofit's sysadmin, Joaquín, has no paging service and assumes a chat mention will wake someone in an emergency.

Phase 2 (Interview) of the `oncall-setup` skill in Anthropic's oncall-kit repository asks what should happen when a page-severity finding can't page, either because no `pager` is bound in `STACK.md` (the map of capabilities to connected tools) or because the page call fails. Claude offers three fallbacks:

- @-mention the escalation group in the on-call channel
- post to a designated always-watched channel
- hold for the morning log, which is sane only for teams with no off-hours expectations

Before the team chooses, Claude must warn that Slack @-mentions don't penetrate Do-Not-Disturb, so an @-mention fallback is business-hours-grade coverage. The choice is recorded in `ONCALL.md`, and a fallback is never invented mid-incident.